**Malformed model values sent to a Claude apps gateway**

A request that leaves out `model`, sends it empty, or sends something other than a string is rejected by the Claude apps gateway with a `400`. The message text identifies which problem occurred. From gateway v2.1.221, a non-string value produces `model must be a string`. From gateway v2.1.228, an absent or empty value produces `model is required`.